A new hire on an e-commerce marketing team is asked to get familiar with the search advertising plugin the team is adding to Claude. He opens its tool list and wants to separate the housekeeping tools from the ones that do advertising work.

Adspirer Search Ads lists 15 tools in total on its Claude marketplace page. Five of them are setup and status tools:

```
start_here
activate_ad_accounts
get_connections_status
get_tool_schema
get_usage_status
```

Going by their names, `start_here` and `activate_ad_accounts` concern setup, while `get_connections_status`, `get_tool_schema` and `get_usage_status` fetch information about connections, tool definitions and usage. The other ten include the read and write tools for Google Ads and Microsoft Advertising (Bing Ads), plus `google_analytics`, `google_search_console`, `google_tag_manager`, `competitor_ads_research`, `audit_conversion_tracking` and `get_campaign_performance`.